**From line 40 to the end of a memory file**

Suppose Claude needs everything in a saved text file from line 40 onward. An end value of `-1` expresses that, while a pair such as `[1, 10]` would return just the first ten lines.

```json
{
  "command": "view",
  "path": "/memories/notes.txt",
  "view_range": [40, -1]
}
```

The pair is `view_range`, an optional input for text-file reads. It belongs to `view`, the Claude API memory tool command whose `path` can be either a file or a directory.